After creating a vault for Claude Managed Agents, the next job is to put an MCP server's OAuth credential in it. With the Go SDK, the OAuth details (here `oauth`, a pointer to `anthropic.BetaManagedAgentsMCPOAuthCreateParams`) are placed in the `OfMCPOAuth` field of `anthropic.BetaVaultCredentialNewParamsAuthUnion`, and a readable label is given through `anthropic.String`. The target vault is identified by passing its ID directly after the context. The method that does this is `client.Beta.Vaults.Credentials.New`.

```go
params := anthropic.BetaVaultCredentialNewParams{
    DisplayName: anthropic.String("Alice's Slack"),
    Auth:        anthropic.BetaVaultCredentialNewParamsAuthUnion{OfMCPOAuth: oauth},
}
credential, err := client.Beta.Vaults.Credentials.New(ctx, vault.ID, params)
```